# Briefing: the commerce-trust-safety skill for reviewers

**What it is.** commerce-trust-safety is a skill in commerce-builder, a Claude Code plugin from the anthropics/commerce-agents repository. It records the rules that the reference shopping and merchant agents enforce in code across four areas (third-party content, writes, identity and memory), points to the module behind each rule, and ends with two adversarial-eval rules. The plugin installs with:

```bash
claude plugin marketplace add anthropics/commerce-agents
claude plugin install commerce-builder@claude-commerce-agents
```

**When it loads.** The skill is intended for work on untrusted tool results, write-tool guards and the scope of agent memory.

**Where related material lives.** `docs/safety.md` carries the same rules. Merchant staging, guardrails, approval and marketplace posture are in the commerce-merchant-operations skill.

**How far a rule reaches.** The agents' three execution paths share one executor, so any rule that sits inside a tool call holds on all three.

**Check to trace: UI components.** `run_presentation` in `commerce_common/presentation.py` and each role's `enrichment.py` handle components shown to users. A component is validated, and its products, orders, metrics or changes are joined from the session's provenance records, which track ids the session has seen. An id lacking provenance is dropped and reported.

**Check to trace: memory writes.** Both `save_memory` and post-turn extraction submit facts to `validate_fact` in `commerce_common/memory.py`. It limits keys to 64 characters and values to 200, requires one of three `MemoryCategory` values, and runs the `MemoryWriteFilter`, whose default refuses values shaped like identifiers. A reviewer should note which customization is in use, because `memory_blocked_patterns` extends the filter while a filter with `checks` replaces it (`MemoryRuntime.build`).